**Where the banner date comes from**

A new plant manager looks at the dashboard of open corrective actions, sees a date in the banner and wonders which field supplies it.

That date comes from `first_recorded_at`, a field in the quality register record contract of the claude-for-manufacturing plugin. It is a required timestamp with zone, written by the `ncr-writeup` skill, which creates each row. The value is kept from the first write, so later updates to the row leave it as it was. The banner shows the oldest `first_recorded_at` across all rows.

In the contract's sample row the first-write time sits beside a later update time:

```yaml
last_written_at: 2026-08-13T15:02:00-04:00
first_recorded_at: 2026-08-12T10:05:00-04:00
```

The manager can therefore read the banner date as the earliest first write among the register's rows.